Writing today's date into a tool description, adding the current time to the system prompt, stripping a reminder out of an old user turn, or deleting early messages all rewrite a conversation that the Claude API has already seen. On models with preserved thinking, Claude Haiku 5.5 among them, the reasoning after such an edit is lost (`drop_block`) or the request fails (`error`). These habits surface in the attribution lines of the Python script `prefix_diff.py`, which begin like this for three of the cases:

```text
tools: lookup_order description changed at char 23
messages[2] (user) content[1] (text) removed
messages[1..2] removed (assistant, user)
```